# Questions and answers: side-by-side scenarios in Claude chat beyond budgets

**Is the side-by-side scenario chart only for budgets?**
No. A typical case is a nonprofit budget facing a possible grant loss, where Claude in the Claude app draws three futures as stacked bars in the chat. The approach carries over to any question with multiple scenarios. Staffing plans and program expansion are two examples, along with anything else where you weigh three futures and want to see which one hurts.

**Which words matter in the request?**
Ask for the scenarios "side by side." For money questions, also ask for a toggle "between dollars and percentages." That phrasing is what gives you one view for comparing, where looser wording can leave you with three charts standing apart.

**Should I adopt the first version that Claude draws?**
Check it against your own understanding first. In a budget-loss scenario, Claude begins with a proportional cut, meaning that each category shrinks by the same share. That is a baseline for discussion and does not amount to a recommendation, since only you know where there is slack and where costs are largely fixed. When the one-sentence summary for a scenario disagrees with your sense of where the pain would land, say so in the chat. The revision will move toward something you would present.

**How do I use the chart outside the conversation?**
There are two routes. For a slide in a board deck, hover over the chart and use the option to copy it as an image. For a live walkthrough, ask Claude to make it an artifact, which you can bring up in the meeting and click through scenario by scenario.